A freelance developer is adding Zoom meetings to a client's Mac app and is drafting an email that asks the client for everything he needs. Attendees will join from the app, and staff may also start meetings as hosts.

The Meeting SDK macOS runbook in the Zoom plugin, a partner-built Claude plugin in `anthropics/knowledge-work-plugins`, lists the required credentials for a Zoom Meeting SDK integration on macOS. The first item is the Meeting SDK app credentials, meaning the Client ID and Secret. The second is a Meeting SDK signature/JWT, which the runbook says is generated by the backend. The third is the meeting identifiers, `meetingNumber` and the password.

For host start flows, the runbook adds a further credential called a ZAK, when needed. His plan therefore includes a backend that produces the signature.